**`ZoomSDKInterop` with `IDisposable`: the recommended implementation**

`ZoomSDKInterop`, in the fix recommended by the Zoom plugin's "UI Integration Guide for Zoom Video SDK Windows", implements `IDisposable` with a `_disposed` flag. Its finalizer calls `Dispose(false)`, and the public `Dispose()` calls `Dispose(true)` followed by `GC.SuppressFinalize(this)`. The protected virtual `Dispose(bool disposing)` calls `Cleanup()` only when `disposing` is true and the object is not already disposed.

```csharp
public class ZoomSDKInterop : IDisposable
{
    private bool _disposed = false;

    ~ZoomSDKInterop()
    {
        Dispose(false);
    }

    public void Dispose()
    {
        Dispose(true);
        GC.SuppressFinalize(this);
    }

    protected virtual void Dispose(bool disposing)
    {
        if (!_disposed)
        {
            if (disposing)
            {
                Cleanup();
            }
            _disposed = true;
        }
    }
}
```